# Decision guide: which Claude billing question leads where?

This guide is for subscribers to Claude Pro, Max, or Ultra plans purchased on the web. Subscriptions made through Claude for iOS or Claude for Android are billed by the Apple App Store or Google Play, and their receipts are in the app store account.

**You want to know how large a monthly API credit is, or when it expires.** Open the Claude Console and go to Settings > Billing in the organization linked to your plan. Monthly API credits are offered for Max, Ultra, and Team plans, and each credit on that page carries its amount and expiry date.

**You suspect API usage raised your plan invoice.** Rule that out, since usage in the linked Console organization is never charged to your Claude plan. The most common reasons an invoice differs from the plan price are a mid-cycle plan change, charged at a prorated amount, and a credit or applied balance. Each appears as its own line.

**You see an "Applied balance" line.** A credit already on your account paid part or all of that invoice. It is neither a new charge nor a discount.

**Your currency differs from what new subscribers nearby are offered.** This is the case for some Pro, Max, and Ultra subscribers. To switch, set the plan to cancel when the current term ends, let the term run out, and buy a new Pro, Max, or Ultra plan. The repurchased plan follows the currency or currency options given to new subscribers in your region.

**The name or address on an invoice is wrong.** Update your billing details under Settings > Billing in your Claude account. The change applies to future invoices only.